# MCP tasks in the Claude Code terminal

MCP task support reached the Claude Code terminal in version 2.1.319, released November 6, 2026. An MCP task is a tool call that an MCP server runs as a task. With this release, Claude Code moved such a call to the background right away and told Claude the result once the task finished. The same version added an environment variable, `CLAUDE_CODE_DISABLE_MCP_TASK_BACKGROUND`, which makes Claude Code wait for the task inside its tool call instead of sending it to the background.